**Q: Which permission scopes does the main Zoom MCP server say it supports?**

Its protected-resource metadata advertised seven scope families, as recorded in the tool reference of the Zoom plugin for Claude (`partner-built/zoom-plugin` in anthropics/knowledge-work-plugins):

```
ai_companion:read:search
meeting:read:assets
meeting:read:search
cloud_recording:read:content
cloud_recording:read:list_user_recordings
docs:write:import
docs:read:export
```

The same reference ties six of them to individual tools as verified scopes. On the main server, `search_meetings` uses `meeting:read:search`, `get_meeting_assets` uses `meeting:read:assets`, `recordings_list` uses `cloud_recording:read:list_user_recordings`, and `get_recording_resource` uses `cloud_recording:read:content`. The two `docs:` scopes are verified for the Zoom Docs MCP server's tools: `docs:write:import` for `create_file_with_content` and `docs:read:export` for `get_file_content`.